**Worked example: estimating the cost of routing requests with the Claude API**

A support team plans to have Claude classify 10,000 incoming requests so that each reaches the right queue. The facts used here come from the evaluation answers in the Claude Cookbook guide "Retrieval augmented generation" (July 2, 2024) and reflect that date.

*Step 1: pick the metrics.* Cost per classification and 95th percentile response time are two key measures for a classifier built on Claude.

*Step 2: take a reference point.* A cited request routing example reached 89.01% accuracy, with a 95th percentile response time of 1.61 seconds and an average cost of $0.0004 per request. At that average, the batch would cost 10,000 × $0.0004 = $4.00. At that accuracy, about 8,901 requests would be routed correctly. Both results only extend the example's numbers, and the team still has to measure its own.

*Step 3: account for tool use.* Suppose the team adds a tool to the classifier. Requests with tool use are priced like regular requests, on the total of input and output tokens. The total grows, however, because four things add tokens: the tools parameter, tool use content blocks, tool result content blocks and a special system prompt. The cost per classification should be measured again once the tool is in place.

*Step 4: compare with actual spending.* On June 27, 2024, Anthropic released the Usage, Cost and Rate Limits tabs in the Developer Console. They showed API usage, billing details and rate limits, which gives the team figures to set against the estimate.